Rafael maintains the bootstrap server that hands Claude Desktop its configuration at a property-management company. Leasing staff will use the Salesforce plugin, and he needs their apps to connect to Salesforce's hosted MCP server with the company's own OAuth client.

The place for this is the `managedMcpServers` key of the bootstrap response. An MDM-delivered managed configuration uses the same key and the same entry:

```json
{
  "name": "salesforce",
  "transport": "http",
  "url": "https://api.salesforce.com/platform/mcp/v1/platform/headless",
  "oauth": {
    "clientId": "YOUR_CONSUMER_KEY",
    "authorizationServer": ["https://login.salesforce.com"],
    "callbackHost": "localhost"
  }
}
```

He replaces `YOUR_CONSUMER_KEY` with the Consumer Key of the agent that the Salesforce admin registered for Claude Desktop in Salesforce's Headless Toolkit App. The `name` stays exactly `salesforce`, since Claude Desktop matches the entry to the plugin's server by name, and `authorizationServer` holds exactly one URL.